Retrieving an email attachment through the Zoom Mail API means naming the mailbox, the message and the attachment in the path of one GET request: `/emails/mailboxes/{email}/messages/{messageId}/attachments/{attachmentId}`. The Zoom plugin in Anthropic's knowledge-work-plugins GitHub repository records this endpoint in its Mail reference file, where the operation ID is `get_email_attachment`.